**Where the add-in remembers who is signed in**

A desktop administrator preparing to rebuild laptops asks how Claude stays signed in to the model endpoint and to connectors between Office sessions. Claude for M365 keeps credentials on the device in two of its stores, and its other stores hold only content.

Local storage holds the signed-in user's identity, meaning the credential the add-in presents to the configured model endpoint. It also holds the Microsoft Entra ID tokens that Microsoft's sign-in library keeps for the add-in, for example the token Claude for Outlook uses to call Microsoft Graph.

The second store, `claude-mcp-gateways`, has an access token for each connector that the deployment configures and the user has authorized, plus a refresh token when the connector issues one.

The add-in doesn't encrypt these credentials. An export of a user's add-in data contains them, so he should treat an export folder as a secret.